**Q: If I allow `example.com` server-wide on self-hosted Claude Managed Agents, is `docs.example.com` covered? And can I carve out one subdomain with the blocklist?**

Yes to the first part: `web_tools.allowed_domains` limits agents to the domains you list along with their subdomains, so `docs.example.com` is included. The carve-out won't work, because `web_tools.blocked_domains`, which blocks the domains you list, can't be combined with allowed domains. Choose one approach for the server. Neither list limits search queries. Every `web_search` query still goes to the search service that your inference provider uses, whatever domains you allow or block. Adding either setting also turns on web tools, and you need to apply the change afterward.